A Message Batches job, or a request for a customer whose organization is billed through a cloud marketplace, can't be charged to the customer. The developer's way to serve it is to pay: set `bill_to` to `self` in the body's `billing_policy`, or leave `billing_policy` out. That route is closed if Anthropic has limited the developer's organization to billing customers. Endpoints that can't bill customers and ineligible customer organizations are the two limits here on Linked billing, in beta on the Claude API.